`.apiKey()`, `.awsAccessKey()`, `.awsSecretAccessKey()`, `.awsProfile()` and `.region()` are the Java methods that configure `AwsBackend`, the Java SDK's beta client for Claude Platform on AWS. They set, in that order, an API key, an AWS access key, its secret key, a named AWS profile and the AWS region. The build, whether Gradle or Maven, must declare two artifacts. Gradle with version 3.27.0 looks like this:

```kotlin
implementation("com.anthropic:anthropic-java:3.27.0")
implementation("com.anthropic:anthropic-java-aws:3.27.0")
```